**`settings-hipaa.json` and `README-hipaa.md` for Claude Code**

`settings-hipaa.json` and `README-hipaa.md` are files in the Claude Code settings examples repository at https://github.com/anthropics/claude-code/tree/main/examples/settings. They are meant for organizations that have the HIPAA configuration applied. The pair gives a fuller `managed-settings.json`, the file an administrator deploys to enforce policy, covering sandboxing, a network allowlist, credential protections, and local data retention.